**Any vision caveats on Microsoft Foundry or Claude Platform on AWS?**

*I've heard that some clouds restrict how images are sent to Claude. Are these two affected? And is Claude Platform on AWS the same as Bedrock here?*

Claude vision has stable status, and four platforms are listed as stable with no platform-specific notes: the Claude API, Claude Platform on AWS, Claude Models on Google Cloud (Anthropic managed) and Microsoft Foundry. Both platforms you asked about are in that group.

The restriction you heard about limits image sources to base64, excluding URL references and Files API `file_id` references. It is stated only for Amazon Bedrock, including bedrock-runtime, and for Claude Models on Google Cloud (Google managed).

So the two AWS entries differ: Amazon Bedrock carries the base64-only note, and Claude Platform on AWS does not.